A product engineer is waiting on a staged release that passed its small first group and then simply stopped advancing. No dashboard shows red, and a colleague says silence means all is well.

Anthropic's On-Call Kit addresses this in its example deploy-rollout triage reference, in a row marked as seen once and unverified (fictional incident INC-158). When a rollout stalls between canary and full, and the ramp gate reads a metric that stopped emitting rather than one that went red, it usually means the gate fails closed on missing data. Failing closed means that it blocks progress, so the ramp is waiting on a signal that will never arrive.

There are two ways forward: fix the signal, or have a human explicitly decide the step. The reference warns never to treat "no data" as "healthy".